**Quality has flattened out. Is the hill-climb finished?**

*Our goal was a better quality score for a Claude-powered app, and it has stopped moving. We also track latency and cost. Pack up?*

Possibly, but consider switching targets first. Among the guardrail metrics and performance fields you haven't optimized yet, find the one with the most headroom, perhaps latency in your case. Point the next round's analysis at it, with the condition that the gains already made must not regress. Get agreement from the person who set the original goal before doing so, since they may regard the work as done. The loop should end once no metric shows obvious room; otherwise report the best variant so far and ask.